**Where do I choose the model in claude-code-action? And tool permissions?**

Both go in `claude_args`, the Claude Code GitHub Action input that passes CLI arguments. Use `--model` to select the model and `--allowedTools` to allow specific tools. A multi-line YAML value lets you give each argument its own line:

```yaml
claude_args: |
  --model claude-opus-5-5
  --allowedTools "mcp__github__list_commits,mcp__github__list_issues"
```

Here the run uses `claude-opus-5-5` and allows two GitHub MCP tools, one for listing commits and one for listing issues. The same input accepts `--max-turns`, which limits iterations and helps cap how much work a run does.